**How to prepare for the privacy-legal cold-start interview**

The cold-start-interview skill sets up the privacy-legal plugin in Anthropic's claude-for-legal repository. Several of its questions can be answered with material you already have.

1. **Find a description of the company.** Part 1 (2-3 minutes) starts with what the company does, because a SaaS vendor, a hardware distributor and a services firm need completely different playbooks. Paste a link to the website, "about" page, Wikipedia article or latest 10-K. A single sentence also works: what you sell, to whom, and whether by direct sales, channel, marketplace or subscription.

2. **List your regulatory footprint.** You will be asked which regulations actually apply, with GDPR, CCPA/CPRA, HIPAA, FERPA and sector-specific rules offered as prompts. Expect questions about open regulator inquiries or consent decrees, and about where data physically lives: US only, EU or multi-region.

3. **Locate any written positions on data processing agreements (DPAs).** Before its structured DPA questions, the skill asks for an existing DPA template, negotiation playbook or fallback-positions memo, either pasted in or given as a file path. If you supply one, Claude is instructed to extract the positions, confirm them with you and skip the matching questions. If you upload no playbook, the skill offers at the end of that part to write your answers up as a standalone, team-facing DPA playbook.

4. **Decide how documents will reach the plugin.** Without a storage connector you paste documents in, and with one the pulls are automatic. For an unconnected service, Claude is told to explain how to connect it. The skill's example uses Box: in Claude Cowork, go to Settings → Connectors → Add → Box → sign in; in Claude Code, add the Box MCP to your config or use `/mcp`.